**The `tool_set_changed` pattern and its neighbor**

`tool_set_changed` names the prefix break caused by adding or removing a plain tool in the middle of a Claude API conversation. On a model that runs the preserved-thinking prefix check, Claude Fable 5.1 for instance, `thinking` blocks produced before that change become invalid. The pattern concerns which tools are present; an edit to an existing tool's description or `input_schema` is reported as `tool_schema_changed` instead. Reordering is not a break, and a `defer_loading: true` tool stays uncounted until referenced.